**Q: My understanding is that Claude batches are guaranteed to finish within 24 hours. Can I promise that to my stakeholders?**

No, completion isn't guaranteed. A batch on the Message Batches API might take up to 24 hours, and it is possible for one to expire without completing in that time. Many finish sooner, with most done in under 1 hour.

Actual processing time depends on three things: how large the batch is, current demand, and your request volume. To see what happened to each request, read its `result` field, which shows `succeeded`, `errored`, `canceled`, or `expired`. Monitor batch status regularly and include retry logic so that unfinished requests can be submitted again.